A reply waiting unsent in the compose box, with a Claude pane open beside the email, is the picture Anthropic uses in its Claude changelog to show how drafting works in Outlook. Drafting and sending are separate there, since a drafted reply remains in the compose pane without going out. This is how Claude for Outlook, the add-in for a user's inbox and calendar, treats its drafts.